**Three places, two reported modes**

Claude on the web and Claude Desktop can put a rendered instance of an MCP App's UI (a view) in three places, yet they report only two display mode values for them. A developer who moves a view into the side panel and then to full screen sees the same value both times, and that value is `fullscreen`. When the view sits within the conversation itself, the reported display mode is `inline`.